# How to attribute Claude Code usage to a repository

An organization that sends Claude Code telemetry from many projects to one OpenTelemetry collector can label each metric and event with the repository that the session ran in. The feature requires Claude Code v2.1.269 or later and is off by default.

**Step 1. Turn on repository tagging.** Set `OTEL_METRICS_INCLUDE_REPOSITORY=true` alongside the usual telemetry variables:

```bash
export CLAUDE_CODE_ENABLE_TELEMETRY=1
export OTEL_METRICS_EXPORTER=otlp
export OTEL_LOGS_EXPORTER=otlp
export OTEL_EXPORTER_OTLP_PROTOCOL=grpc
export OTEL_EXPORTER_OTLP_ENDPOINT=http://localhost:4317
export OTEL_METRICS_INCLUDE_REPOSITORY=true
claude
```

The resulting `vcs.*` attributes go only to your own exporters. Anthropic's telemetry excludes every `vcs.*` key.

**Step 2. Choose what to group by.** Claude Code reads the repository's `origin` remote once per session and derives up to four attributes from it:

* `vcs.repository.url.full` holds the browser URL without `.git`, such as `https://github.com/example-org/example-repo`.
* `vcs.owner.name` holds the owner or group path, such as `example-org`. It is omitted when the remote path has a single segment.
* `vcs.repository.name` holds the bare name, such as `example-repo`.
* `vcs.provider.name` is `github`, `gitlab`, `bitbucket`, or `gitea` when Claude Code recognizes the host or URL shape. It is omitted otherwise.

**Step 3. Override a value if needed.** HTTPS and SSH clones of one repository can report different URLs. To replace a derived value, declare its `vcs.*` key in `OTEL_RESOURCE_ATTRIBUTES`, the variable for custom attributes. Declaring `vcs.repository.url.full` has a wider effect than the other keys: Claude Code then reports only the keys that you declare. Add the owner, repository name, and provider keys as well if you still want them.